Changing `--token-version` between two runs of `setup init` rotates the token of an MCP tunnel on Claude Platform (research preview). The flag is a change-detection string with no default value, and the Helm chart and the Compose example both begin with `1`. Moving from that starting point to another value could look like this:

```bash
docker compose run --rm setup init --output=dir:/path --token-version=2
```

This assumes that `API_URL` and the Workload Identity Federation variables are set in the environment.